**Taking longer than expected** is the status in Claude Platform's Verification Portal for a cloud account that is linked but whose sharing of existing user profiles has stalled. When it doesn't clear, reach out to your account team or Anthropic support. Its counterpart, **In progress**, also marks a linked account, but there Anthropic is still sharing your existing user profiles with it and the right response is to wait. Both appear when you open the account from the **Linked accounts** page.